What If the Steward Built This, a plugin in the Claude marketplace, gives a plain-verdict review when it is asked to have the Steward take a look. Its listing names five things the review covers. These are the asset with its numbers, what stays protected and who may touch it, the team's own past rule, a runbook that a second person has performed, and a fallback for every single point of failure.